# Migration Notes: Claude Opus 4.8 to Claude Opus 5 in the Java SDK

A Java application that changes only its model id from Claude Opus 4.8 to Claude Opus 5 should recheck how it handles thinking, the reasoning Claude performs for a request. Four points matter.

**1. Leaving out `.thinking(...)` means something different.** On Opus 4.8 and Opus 4.7, a `MessageCreateParams` built without that call ran with no thinking. On Opus 5 the same request runs adaptive thinking, in which Claude decides when and how much to think. Passing `ThinkingConfigAdaptive` explicitly on Opus 5 is equivalent.

**2. Turning thinking off is conditional.** Opus 5 accepts `ThinkingConfigDisabled` only when effort is `HIGH` or lower. Combined with `XHIGH` or `MAX`, it produces a 400. Effort is the level set through `.outputConfig(OutputConfig.builder().effort(...).build())`.

**3. The default effort is specific to the model.** Opus 5 defaults to `high`. A later move to Claude Opus 5.5, Claude Opus 5.6 or Claude Sonnet 5.6 lands on a default of `medium`, and on those three models effort, not a token budget, is the control for thinking depth.

**4. Empty thinking text does not prove that thinking is off.** The display setting defaults to omitted on Opus 4.7+, which covers both ends of this migration, and also on Sonnet 5+, Fable 5/5.1/5.2 and Mythos 5/5.1/5.2. Summarized thinking text has to be requested:

```java
.thinking(ThinkingConfigAdaptive.builder()
    .display(ThinkingConfigAdaptive.Display.SUMMARIZED)
    .build())
```

Requests that relied on Opus 4.8 not thinking need an explicit decision: accept adaptive thinking on Opus 5, or disable it and keep effort at `HIGH` or below.